**The 30-second cutoff for a replaced refresh token**

The 30-second cutoff governs what `auth.claude.com` does when a Linked billing refresh token (Claude Platform OAuth, beta) arrives after it has been replaced. Every refresh replaces the token that was sent. If the old token shows up again within 30 seconds, the connection, which ties the customer's Claude organization to your user profile, survives. Past 30 seconds, the request gets `invalid_grant` and the connection ends: all tokens are revoked, the customer's status becomes **Unlinked**, and billing them is impossible until they link again.